# Case study: a research subagent hits the compaction limit

A primary agent in a Claude Managed Agents (beta) session with async tools delegates a literature search to a subagent. The subagent's thread has three scripts open when it stops at the compaction limit. Script A is downloading papers, script B waits only on your confirmation, and the server has paused script C because the agent has a lot of unread output.

**Script C.** After a stop other than the budget, the server ends a subagent thread's scripts that it paused for unread output.

**Path one: a message arrives early.** The primary thread sends a follow-up while A is still working. On a subagent's thread, the next message after any stop but the budget ends scripts, provided it comes before the thread goes idle. A ends. B stays open because it waits only on you. The rule doesn't apply to an error that comes as a thread starts to run again.

**Path two: no message arrives.** The thread goes idle once each script has ended or needs an answer. A finishes, B still needs you, and the idle event has `requires_action`. The compaction stop is now hidden from idle events, because no later one has that stop's own reason. The subagent's thread doesn't terminate, and the agent can continue after your answer or message.

**If B had never existed.** With no message and no script left open, the idle event would carry the stop's own reason. Examples of such reasons are `budget_reached` and `retries_exhausted`, and after a refusal the event can have `end_turn`.